**Q: I run a help desk. Does the Agent SDK workshop have an exercise where the agent sorts tickets and decides when to escalate them?**

Yes, that's `customer-support/`, one of the breakouts in Anthropic's Agent SDK workshop (`anthropics/agent-sdk-workshop`, under `02-breakouts`). A breakout is an exercise where you build an agent by combining pre-built tools and sub-agents and writing its instructions.

The agent in `customer-support/` handles three things:

- ticket triage
- responses grounded in a knowledge base (KB)
- escalation judgment

The workshop recommends it for people who work on support, CX or customer-facing products. You shape the agent's behavior by editing the component picks and system prompt in `config.py`, with no code to write.